**I've shipped plenty of features and know what I want. Can I assume `/feature-dev` treats its question round as optional?**

No. Phase 3 of the Feature Development Plugin's `/feature-dev` command, Clarifying Questions, is flagged "CRITICAL" with the words "This is one of the most important phases. DO NOT SKIP." Claude is instructed to review the codebase findings and your original request, then identify what is underspecified: edge cases, error handling, integration points, scope boundaries, design preferences, backward compatibility and performance needs. All questions are to be presented in a clear, organized list, and Claude must wait for your answers before moving to architecture design.